The Code with Claude session "Building AI-native across industries with NTT, Mizuho and Mercari" brought together leaders from the three named companies, and its conversation covered three topics. The first was where each company placed its first serious bet. The second was what it took to get from pilots to production. The third looked ahead to the bets coming next.